Every Friday, a tidy-up script runs for a garden center's plant-care leaflet generator. It wipes the local folder of downloaded drafts, and the developer assumes that the week's trial runs are then gone. Each run had an agent revise a leaflet until a checker accepted it.

Those runs were Claude Managed Agents sessions working toward outcomes, a beta feature (header `managed-agents-2026-04-01`) in which a grader measures work against a rubric. Sessions are stateful resources, and the platform keeps each transcript until the developer deletes it. Clearing local copies leaves it in place. So does reaching the result `satisfied`, which only moves the session to `idle`.

The script needs an added step that deletes the stored transcripts on the platform side. Outcomes are not eligible for zero data retention (ZDR), apart from self-hosted Managed Agents under Legacy ZDR.